**Finding a colleague, an email or a meeting with Claude**

Someone working in Claude may need to find a coworker with a certain expertise, open one particular document, check an Outlook or Gmail email, or get the details of a meeting. All four tasks appear in the Claude marketplace listing for one connector, Glean. On employee lookup, the listing gives three ways to search: name, role or expertise.